Where does the AI job execute, and which safeguards apply to it? It executes on the team's own GitLab runners, and the project's branch protection and approvals are the ones in force. Those two properties are the reason that the beta integration Claude Code for GitLab CI/CD is described as secure by default.